# Search your repository: four Agent SDK patterns and their replacements

Before porting a Claude Agent SDK project to Claude Managed Agents (beta, header `managed-agents-2026-04-01`), run these text searches. Each hit marks code to rewrite. On Amazon Bedrock, read Claude Managed Agents for Amazon Bedrock first, because parts of the migration guidance don't apply as written.

**Search for `ClaudeSDKClient` and `query(`.** Each becomes a session that you create and then exchange events with. Python uses `client.beta.sessions.create(...)`, Go `client.Beta.Sessions.New(...)`, C# `client.Beta.Sessions.Create(...)`, PHP `$client->beta->sessions->create(...)`, and Java and Rust `client.beta().sessions().create(...)`. From a shell, use `ant beta:sessions create` or curl with `POST /v1/sessions`.

**Search for `permission_mode` and `can_use_tool`** (TypeScript: `permissionMode`, `canUseTool`). Choose a `permission_policy` for each tool: `always_allow`, `always_ask` or `auto`. Calls that pause for approval need a `user.tool_confirmation` event from your client. Under `auto`, a call that the server evaluates as safe runs without reaching your client.

**Search for `add_dirs` and `cwd`** (TypeScript: `additionalDirectories` for the former). List the files behind those paths and upload or mount them as session resources. The built-in tools from `{"type": "agent_toolset_20260401"}` work on the sandbox's `/workspace`.

**Search for `@tool`** (TypeScript: `tool(`). Declare each one as `{"type": "custom", ...}` on the agent and add a reply path. In this Python handler, `handlers` is your own dictionary entry point for the function, and `event` is an `agent.custom_tool_use` event:

```python
result = handlers["get_weather"](**event.input)
client.beta.sessions.events.send(
    session.id,
    events=[
        {
            "type": "user.custom_tool_result",
            "custom_tool_use_id": event.id,
            "content": [{"type": "text", "text": result}],
        }
    ],
)
```

The `content` value is a list of blocks, and `custom_tool_use_id` ties the answer to the call that asked for it.